Keeping containers stateless while enforcing a rate limit across several replicas of an authless MCP server calls for doing that enforcement at the edge, with a service such as Cloudflare or Cloud Armor. The limiter inside the server, a tiered token bucket, covers just its own replica and serves as a backstop. This division of work is set out in `abuse-protection.md`, a reference file of `build-mcp-app` in Anthropic's `mcp-server-dev` plugin.